**Tired of approving one site at a time**

A market research team keeps asking its administrator to unblock yet another public data site for Claude in Slack. He has added dozens of entries and wants to open everything at once.

Claude Tag supports allow-all egress, meaning outbound traffic to any host. It is configured as an allowed domain entry whose value is `*`. That entry admits requests to any host on the ports it lists, so the port list still limits what goes out. Requests admitted this way travel without credentials.

In an Anthropic-hosted environment, the `*` entry has further limits. Private and internal network addresses remain blocked, and so do cloud metadata endpoints. The researchers get the public sites they asked for, but the entry won't let a session reach a server on a private address.